Did the request fail, or did Claude simply finish generating for some reason? The Claude Messages API separates these outcomes. A failure to process the request yields an HTTP status in the 4xx or 5xx range with error details in the response, and that is an error. A request that was processed returns a message, and a field in the body explains why output ended, for example by reaching the token limit. That field is `stop_reason`.